# Plugin hooks in Claude Desktop on 3P

A plugin can carry hooks, which run at set points in a session. They live in the plugin's `hooks/` folder or in its manifest. In Claude Desktop on 3P, plugins reach users through marketplaces, among other routes, and an administrator can use a marketplace to give every user the same hook. The marketplace is added to `allowedPluginMarketplaces`, and its `installationPreference` is set to `"required"`. Timing depends on a fetch: once Claude Desktop has fetched the marketplace, each session runs the hooks, no later than its first message.

Two minimum versions apply. Chats run hooks only in Claude Desktop 1.52386.0 or later, and Code sessions run marketplace hooks only in 1.32352.0 or later.

A required plugin's hooks can still be switched off in local Code sessions. A user can do so with `disableAllHooks`, set in their own Claude Code settings or in a project's. The organization has a control as well: in Claude Desktop 19.56994.0 or later, the Claude Code settings in the Enterprise Admin Console can turn off the organization's plugins' hooks in local Code sessions, or add hooks to those sessions.

Plugins that users install from some other marketplace behave differently, because the place of installation sets their reach. One installed outside **Code** runs its hooks in tasks and chats. One installed for Claude Code runs them in Code sessions. Since Claude Desktop 20.12914.0, the first group reaches further, as most plugins installed outside **Code** also run their hooks in local Code sessions.